**Granting or removing Claude Code access on a legacy Enterprise plan**

On a Claude Enterprise plan with the legacy Chat and Chat + Claude Code seats, a member's access to Claude Code follows their seat type. Putting someone on "Chat + Claude Code" gives them Claude Code, while putting them on "Chat" takes it away. Such changes draw on the seats the organization already has. Admins and above make them in Organization settings > Members by finding the member and using the dropdown under **Tier**.